**Q: Can someone show me a curl command for adding a workspace to a telemetry destination on api.anthropic.com? I'm not sure what JSON to send.**

You send no JSON. On the Claude API, the beta Add a Telemetry Destination Workspace call is a POST without a body, and both IDs travel in the URL:

```bash
curl https://api.anthropic.com/v1/organizations/telemetry_destinations/$DESTINATION_ID/workspaces/$WORKSPACE_ID \
    -X POST \
    -H 'Content-Length: 0' \
    -H 'anthropic-version: 2026-10-21' \
    -H "Authorization: Bearer $ANTHROPIC_API_KEY"
```

Set `$DESTINATION_ID` to the destination's `tdst_...` ID and `$WORKSPACE_ID` to the workspace's `wrkspc_...` ID. The `Content-Length: 0` header reflects the empty body, and your API key goes in the `Authorization` header as a Bearer token. The destination needs a workspace list, because one whose `workspaces.type` is `all` returns 400.